The `k12-lesson-differentiation` skill from Anthropic tells Claude to create a lesson's Design canvas from the Design type with just the lesson title, and to skip the canvas if no document became Design pages. The reply supplies the canvas link and the Design type's own instructions, which Claude follows from then on. Reading and writing the canvas's data may need a second tool, which Claude should load before deciding it can't write. If creating or writing fails, every document becomes a Word file through `rendering/docx.md`, with no mention of a canvas.